Per-task billing makes the arithmetic turn bad quickly for bulk historical pulls or high-volume work, while a need where one event sets off an action, such as acting each time a work order is created, fits well because the service manages the trigger and the plumbing. That trade-off describes Zapier, according to the build-connector skill in Anthropic's Small Business plugin. Claude turns to it for tools absent from the Claude connector directory but among Zapier's 8,000+ apps, following the file `use-zapier.md`.